"Add a dark theme" is the entire request that a developer gives Claude Fable 5.2 for her knitting-pattern viewer. The theme arrives, layered onto a tangled stylesheet, with a note that the row counter next door has an off-by-one bug. The bug is described but left in place.

This matches what Anthropic saw in testing on small coding tasks. When a prompt said nothing about who owns the code, Claude Fable 5.2 tended to add to the existing structure and to report nearby problems instead of fixing them.

The missing piece is a statement of ownership. If she wants broader changes, she can write: "This project is mine alone. Reorganize the stylesheet if that helps, and fix bugs you find nearby." If the code belonged to another team, she would state that instead.